Structured output from Claude on Microsoft Foundry or Amazon Bedrock, requested from PHP, is defined with a raw schema. The reason lies in the clients: as of Anthropic PHP SDK 1.22.0 at least, `Foundry\Client` and `MantleClient` do not accept the SDK's structured output helpers. Those helpers are the `StructuredOutputModel` classes, so code written around them needs its schema supplied in raw form before it moves to one of these two clients.